**`teams` and `team` in the Linear GraphQL API**

`teams(filter, first)` lists the teams in a Linear workspace, and `team(id)` fetches a single team. According to the linear-api skill reference in Anthropic's claude-tag-plugins repository, `team(id)` accepts either the team's UUID or its key, the short human-readable identifier such as `ENG`. Three mutations manage teams: `teamCreate(input)`, `teamUpdate(id, input)` and `teamDelete(id)`.

```graphql
{ team(id: "ENG") { id key name } }
```